**I'd assumed the Vanta plugin for Claude was read-only when it comes to policies and controls. It can pull them up but not create anything, right?**

That's mistaken. The Vanta connector plugin in the Claude marketplace is described as able to both read from and manage a trust management program in Vanta, and its listed tools include several that create or add things. For policies there are `createPolicies` and `checkRemainingPolicyDrafts`. For controls there are `createControls` and `createPolicyControlMappings`. Tests are covered by `assignTestOwnership`, evidence requests by `addDocumentsToEvidenceRequest`, and documents by `createCustomDocuments`.

One caveat applies: the tools you actually get depend on your connected organization's enabled Vanta features and on your user permissions, so a particular account may not see all seven.